Sybill is a plugin listed in the Claude marketplace on claude.com. It lets users ask AI about their sales calls, deals and pipeline, and its listing carries the tagline "Ask AI about your sales calls, deals & pipeline". The same listing describes Sybill as "the context layer for your revenue org." An "Add to Claude" link appears on the listing page.